**I moved someone into a different directory group. Do I have to push a new MDM profile to their laptop for Claude Desktop to notice?**

No re-push is needed if your Claude Desktop bootstrap server maps directory groups to profiles. The bootstrap server is the endpoint you host that returns each user's configuration, and because it chooses the profile from the user's group, the move is picked up the next time the app refetches its configuration.

Being picked up is not the same as being applied, though. The new configuration takes effect only when that user's app next launches. If the person says nothing has changed yet, check whether Claude Desktop has been launched again since the refetch.